**I've found what looks like a theoretical weakness in an MCP feature. Is that enough to get it removed faster than the normal year?**

A theoretical concern alone does not qualify. Expedited removal, the route that shortens the twelve-month minimum deprecation window for a Model Context Protocol (MCP) specification feature, is reserved for an "active security risk", and the term has a narrow definition. The vulnerability must have either a published security advisory or documented in-the-wild exploitation. In addition, no in-place mitigation may exist for it. If either part is missing, the fast route is closed. A security, privacy, or interoperability risk that cannot be mitigated in place is still grounds for proposing an ordinary deprecation with the standard window.